Writing a review rule directly in `REVIEW.md`, instead of linking out to it, solves one kind of skip in Claude Code's Code Review. The problem arises when a pull request changes a file or folder that `REVIEW.md` links to. If the review is unable to drop just the lines holding that link, it skips that `REVIEW.md`. When the skipped file is the root one, the files it includes deserve the same check. Among the link-related causes behind a **Claude Code Review** check run message, this is the link to a changed file.